**Q: On my Mac I asked Claude Code to search my home folder, and nothing from `~/Library/Containers` came up. Does it ignore that folder?**

It skips it when the search begins higher up. On macOS, Claude Code 2.1.333 (November 30, 2026) changed Claude's `find` and `grep` to skip two folders when searching from a folder above them:

```
~/Library/Containers
~/Library/Group Containers
```

The same change covered the Grep and Glob tools in the desktop app's Code tab. A search that starts at your home folder or at `~/Library` starts above both folders, so their contents are left out of the results. The change was specific to macOS and was tied to where the search starts.